**Message threads: the create-request rule for tokenless recovery**

Message threads add a rule to no-token recovery in Resumable Messages (beta on Claude Platform). When a thread's turn is unfinished and has no usable resumption token, the developer sends the full conversation in a new create request. There is one exception: a request that only adds a `user` message. Should that request return `thread_not_found`, the exception no longer helps, and the full conversation goes into a new create request after all.